`entra_sso=1` is a Claude Office add-in manifest setting that makes the add-in acquire an Entra ID token at startup. Bedrock uses the token as the STS web identity, the bootstrap endpoint (a service the organization hosts for dynamic config) uses it as Bearer auth, and per-user attributes ride inside it as `extn.*` claims. Admin consent is a prerequisite; without it, every user hits a Microsoft consent dialog on first open. Setups that don't need Entra, such as static gateway config or Vertex with Google OAuth, should leave it off.